A freelance developer is adapting a spreadsheet-chat demo for a bookkeeping client and starts sketching a database table so that past conversations survive a server restart. The demo is the assistant-ui × Claude Managed Agents quickstart (`managed-agents/assistant-ui` in the GitHub repository anthropics/claude-quickstarts), and it needs no such table. Each conversation is one Managed Agents session, and that session is the only state: the app has no database, message store or in-memory transcript.

The sidebar is `sessions.list()`. Opening an old chat replays `sessions.events.list()`. The live chat uses the same reducer, the function that turns events into messages, to fold the tail of new events. The setup guide warns that adding a table "just to remember the conversations" re-implements what the session already is. Restarting the dev server mid-conversation and reloading brings the transcript back, because it never lived in the app.